**2.67 versus 1.33 fluency behaviors**

A Claude.ai user can take Claude's first answer and switch to a new task, or can stay and improve the work by building on earlier exchanges. In Anthropic's data, conversations of the first kind averaged 1.33 fluency behaviors, and those of the second kind averaged 2.67 additional ones, about twice as many. The February 2026 AI Fluency Index, which reported this association, calls the second habit iteration and refinement.